**Troubleshooting questions for decks made with Anthropic's pptx skill**

*Why is my chart text in Arial when the theme uses another font?*
The `pptxgenjs` library hard-codes chart text as Arial. Set the chart's `*FontFace` options to `"+mn-lt"`, the theme body font (`"+mj-lt"` is the heading font). Charts are the only place to name a font once the theme exists. The skill defines `THEME` with `name`, `headFontFace`, `bodyFontFace` and hex `colors` (`dk1`, `lt1`, `dk2`, `lt2`, `accent1` to `accent6`, `hlink`, `folHlink`), while `pres.theme` receives just the two fonts.

*Why is placeholder prompt text black?*
Chart, image and table placeholders need a `color` like text placeholders do, alongside position, size and weight. Lacking it, prompt text and arrays of runs are hard-coded `000000`.

*Where do the footer, logo and page number go?*
On the layout, never on a slide. The skill makes one `defineSlideMaster()` layout per frame: title, section divider, title only, chart + commentary, and table. Footer text, logo and `slideNumber` are set there.

*Why does my long table run off the slide?*
`addTable({ placeholder })` reads only x and y from the placeholder, so always pass `w`. Once the table auto-pages, the placeholder is ignored. Pass `x`, `y` and `autoPageSlideStartY` with the same value as `y`, or continuation pages are laid out from the top margin. Give the layout a `margin` whose bottom clears the footer, and title the extra slides through `slide.newAutoPagedSlides`.

*Why did `python-pptx` strip my formatting?*
Writing `text_frame.text = "..."` reduces the paragraph to one unstyled run; assign `run.text` instead. The skill names two more limits: the library cannot duplicate a slide, offering only `add_slide(layout)`, and `add_picture` raises `UnidentifiedImageError` on SVG or EMF template art.